**When the script is the wrong place to edit**

Anders administers tools for a construction firm. His script relabels the stored service logins one after another, and he wants it to skip any that have to be handled somewhere else.

These logins are Claude Tag Bundle credentials, secrets that a Bundle holds for outside services. The credential object includes a boolean field, `read_only`, that settles the question. In the example response of the Claude API's beta Update Bundle Credential endpoint it appears as:

```json
{"read_only": false}
```

A credential whose `read_only` is true is changed in claude.ai instead of through this endpoint. Anders can have the script skip credentials where the value is `true` and list them for editing in claude.ai. The endpoint's error list also includes `credential_read_only`, with HTTP status 400, and the script can read that code from `error.details.error_code` in the response body.